Halfway through porting a reimbursement assistant from the OpenAI Agents SDK, Tomás wonders where to attach his message and answer validators. He keeps looking for a decorator.

In the Python Claude Agent SDK, he needs none. The validators become ordinary functions called in his own run function. The input check runs before `ClaudeSDKClient` starts, and the output check runs on `ResultMessage.result`, the final answer, once the loop has finished. Nothing raises a tripwire exception: a failed input check returns early, and a failed output check overrides the result.

```python
async def run(msg):
    allowed, rejection = input_check(msg)
    if not allowed:
        return rejection
    messages = []
    async with ClaudeSDKClient(options=options) as client:
        await client.query(msg)
        async for event in client.receive_response():
            messages.append(event)
    final = messages[-1].result
    ok, override = output_check(final or "")
    return final if ok else override
```

`input_check` and `output_check` are his functions, each returning `(allowed, message)`, and `options` is his `ClaudeAgentOptions`.